**Which Claude surfaces have plugin attribution**

Plugin use is attributed on three surfaces only: Cowork, Claude Code, and Chat and Cowork unified. For that reason, a breakdown by product on the organization analytics `/plugins` endpoint of the Claude API shows nothing but `cowork`, `claude_code` and `chat_cowork_unified`. A report built on that endpoint will never find `chat` or `office_agent` rows, even though both belong to the five canonical Cost & Usage product names.